A higher `max_tokens` (the Claude API's cap on one response) buys an agent room for the occasional long turn. On Anthropic's internal repository tasks, nearly all turns finished well under 16,384 tokens, but a single turn over the cap ends the entire attempt. Claude Fable 5.2 shows the effect: given a higher cap, 1.7% of its turns went beyond 16,384 tokens, while a cap of 16,384 ended 85% of its attempts.